**Why would a triage tool care whether a demand came by courier or email? And what categories does it sort letters into?**

The `/demand-received` skill in the claude-for-legal litigation-legal plugin records the delivery method because it matters for deadline calculation. It tells Claude to note whether the letter arrived certified, by email or by courier, and it separately captures the date received versus the date signed.

For classification, the skill uses six demand types: payment, breach/cure, cease-and-desist (written as C&D), preservation, settlement, and other. Both the delivery method and the demand type are extracted in the skill's first step, when Claude reads the incoming letter.